Thinking blocks and redacted thinking blocks are the two kinds of content block that thinking, Claude's reasoning before an answer, can add to a Messages API response. Summaries and signatures go with these blocks, which can also be streamed and sent back in later requests. This Python SDK loop prints the text of the thinking blocks in `response`, a result of `client.messages.create`:

```python
for block in response.content:
    if block.type == "thinking":
        print(block.thinking)
```

That text is a readable summary when the request sets `display` to `"summarized"` in the `thinking` field.